To get rid of a skill that you keep for yourself or for one project in Claude Code, delete its folder. The `/skills` list stops showing it during the same session, while anything already loaded from it is governed by the skill content lifecycle. For a project skill named `deploy`, the folder is `.claude/skills/deploy/`; for a personal skill, the path follows the pattern `~/.claude/skills/<skill-name>/`.